**Why FedRAMP status follows the host: the case of Claude**

The question of whether a Claude model is FedRAMP authorized starts from a category that Anthropic says does not fit. FedRAMP and DoD Impact Levels are certifications for cloud services, meaning infrastructure, platform and software as a service (IaaS, PaaS, SaaS). In Anthropic's explanation, AI models are software components and not cloud services. Claude models deploy within authorized environments, and customers maintain their compliance posture through the hosting platform.

Several details of Claude's government availability fit this principle. The FedRAMP level differs by environment. Amazon Bedrock in AWS GovCloud, Google Vertex with Assured Workloads and Claude for Government are all FedRAMP High, whereas Bedrock in the AWS US East/West regions supports FedRAMP Moderate.

The FedRAMP Marketplace listing for Claude for Government appears under its host's name. Because the product runs on Palantir's FedStart platform, its FedRAMP High authorization is listed under Palantir Federal Cloud Service – Supporting Services.

New models also arrive differently on each route. For Claude in Amazon Bedrock in AWS GovCloud, AWS authorizes each model separately. The Claude for Government application typically gets new Claude models shortly after their commercial release, and its administrators decide which models each user can access.

Claude Enterprise shows that authorization is sought service by service. It is not FedRAMP authorized today. Anthropic is seeking FedRAMP Moderate for it through the FedRAMP 20x program and appears on the FedRAMP Marketplace as "in process," without a confirmed timeline to share yet.